**I'm digging through a Claude Code debug log because my mod's `settings.read` values get ignored. What do "the merge never settles" and "refused to the engine" mean?**

The line `settings.read: the merge never settles for <key>` means that the keys it names keep the values from the settings sources. Set those keys in a settings file.

The line `settings.read: refused to the engine` means that Claude Code's request for settings was refused, so it discarded every hook's value, yours included. You need to find what refused it. If a `settings.read` hook refused with `{ deny: reason }`, the line shows that reason in parentheses, so search your mod's code for it. When your code doesn't contain it, turn off your other mods one at a time, or ask your administrator to for a mod your organization deployed.